**Where should the limits live: system prompt or config?**

*I've written a long list of rules for my Claude Managed Agents agent about staying away from certain sites. Feels thorough!*

Put the limits in configuration. Model behavior is not a security control in Managed Agents (beta), so plan for an agent that can act on external sites in ways you did not ask for. One example is retrying in a different way after a site blocks a request. Two mechanisms restrict what it can do. Network settings on the cloud environment, such as `limited` networking with `allowed_hosts`, set which hosts the sandbox can reach. Permission policies set whether tool calls need approval; the default is `always_allow`, and `bash` can be moved to `always_ask` or `auto`.